The checklist at a museum's collections-database team has "install credential removed" ticked, because an engineer deleted it from the cluster right after connecting Claude Enterprise to their MCP server:

```bash
kubectl -n mcp-tunnel delete secret tunnel-setup
```

That command is the correct first step for an MCP tunnel installed with the **Setup token** option, but it only removes the stored copy. The token itself stays valid, and its holder can add or revoke a certificate authority on the tunnel until the token is revoked or expires. An Owner still has to revoke it under **Setup tokens** on the tunnel's page in claude.ai.

The engineer also planned to strip the matching reference from the install's values. That edit is skipped: `certificates.setupTokenSecret` stays in place, since later upgrades and syncs work even though the Secret is gone.